Some workplace search requests can be read in ways that are truly separate and would return very different results, and some are unclear in a way that significantly changes which connected tools should be searched. Only in those two cases should Claude stop to ask the user, and then a single focused question is preferred to a guess. That rule for handling ambiguity comes from `search-strategy`, a skill in the enterprise-search plugin published in the anthropics/knowledge-work-plugins repository on GitHub.